# Questions and answers: patents and originality in the Claude for Legal contributor agreement

These answers describe the Individual Contributor License Agreement v2.2 for Claude for Legal, a project of Anthropic, PBC.

**Does an edit to existing material count as a Contribution?**
It can. A "Contribution" is any original work of authorship, and modifications or additions to an existing work are included. The work must be intentionally submitted to Anthropic for inclusion in, or documentation of, a product that Anthropic owns or manages. The agreement calls those products the "Work."

**Does a Contributor license every patent they hold?**
No. Section 3 applies only to claims licensable by the Contributor that are necessarily infringed by the Contribution alone or by its combination with the Work to which it was submitted.

**What does the patent license allow, and for whom?**
Anthropic and recipients of software it distributes may make, have made, use, offer to sell, sell, import, and otherwise transfer the Work. The license is perpetual, worldwide, non-exclusive, no-charge, royalty-free, and irrevocable except as section 3 states.

**When does a patent license end?**
Termination applies to an entity that institutes patent litigation, including a cross-claim or counterclaim, against the Contributor or any other entity, alleging that the Contribution or the Work amounts to direct or contributory patent infringement. That entity's patent licenses under the agreement for that Contribution or Work terminate as of the filing date.

**What must a Contributor say about third-party patents?**
Section 5 has the Contributor represent that submissions include complete details of any third-party license or other restriction associated with any part of the Contributions, related patents and trademarks included, of which the Contributor is personally aware.

**Must the material be the Contributor's own?**
The Contributor represents that each Contribution is their original creation. Section 7 addresses submissions on behalf of others.